A teacher who asked for editable, printable lesson documents needs to know when none could be produced. Pasting the material into the conversation without comment would hide that outcome. For the case where making the documents fails entirely, Claude is instructed to state the failure openly, and a silent fallback to chat is ruled out. The instruction is part of Step 5 of `k12-lesson-differentiation`, a skill in Anthropic's anthropics/k12-teacher-skills repository.